**Design note: a pipeline from lease PDF to structured summary with Claude**

This Python pipeline has three stages: extract, summarize, parse.

*Extract.* `pypdf` reads the file, and two substitutions delete page numbers and excess whitespace. Here `url` points to a lease PDF.

```python
from io import BytesIO
import re
import anthropic
import pypdf
import requests

reader = pypdf.PdfReader(BytesIO(requests.get(url).content))
text = "\n".join([page.extract_text() for page in reader.pages])
text = re.sub(r"\n\s*\d+\s*\n", "\n", text)
text = re.sub(r"\s+", " ", text)
```

Teams on other stacks can follow Anthropic's examples, which use `pdf-parse` for TypeScript, `PdfPig` for C#, `github.com/ledongthuc/pdf` for Go, `org.apache.pdfbox:pdfbox` for Java, `smalot/pdfparser` for PHP, `pdf-reader` for Ruby and `pdf-extract` for Rust.

*Summarize.* The variable `prompt` holds the instructions followed by `text`. The request goes to Claude Opus 5.6 through the Anthropic Python SDK, and the summary comes from the first content block whose type is `text`.

```python
client = anthropic.Anthropic()
response = client.messages.create(
    model="claude-opus-5-6",
    max_tokens=16000,
    system="You are a legal analyst specializing in real estate law, known for highly accurate and detailed summaries of sublease agreements.",
    messages=[{"role": "user", "content": prompt}],
)
summary = next(block.text for block in response.content if block.type == "text")
```

Style is set in the prompt. Changing its details adjusts how verbose Claude is, how much technical vocabulary appears, and whether the summary stays high-level or goes into detail.

*Parse.* The prompt asks for each part of the summary inside its own XML tags. Post-processing can then lift out each part, which yields uniformly structured summaries that can be adapted to the use case.